**Questions and Answers: Why Anthropic Built a Directory of Tools for Claude**

**What did Anthropic introduce, and when?**
The company introduced a new directory of tools that connect to Claude on July 14, 2025. Users can explore the tools in it and try one with a single click.

**What problem was the directory meant to address?**
Under the heading "Context changes everything," Anthropic wrote that most AI interactions start with the person explaining everything. It listed project details, deadlines, and tools as the things repeated over and over again. In its words, "It's like starting from scratch every time."

**How did Anthropic show the difference that a connected tool makes?**
It paired two prompts. Asking Claude to "write release notes for our latest features" might produce a helpful template. Once Claude is connected to a tool like Linear, the user can instead ask it to "write release notes for our latest sprint from Linear." According to Anthropic, Claude then pulls the user's actual Linear tickets and generates professional release notes, ready to publish.

**How does the Linear example relate to the problem of repeated explanation?**
In the connected case, the details of the sprint come from the Linear tickets that Claude pulls. The first request ends in a template, while the second ends in notes built on the user's real tickets.

**Was Linear the only tool Anthropic had in mind?**
No. Anthropic wrote of "tools like Linear," and its other example uses of Claude with connected tools involved Notion, Canva, Figma, and Stripe.